**Looking for secrets or path text in the Claude Tag Activity Feed**

A credential's secret can't be recovered from the Activity Feed, and neither can the wording of a path prefix or path pattern. For current path text, read the domain entry or the credential through the Claude Tag API (beta, Claude Enterprise only), noting that a read-only credential's paths appear only in claude.ai. The omission covers every credential event and every rule event for Claude Tag Bundles, including `ccr_agent_proxy_credential_updated` and `ccr_agent_proxy_rule_updated`.